**Q: Several server tools ran, then the request was refused. After I redeem the credit token on another model, do those tool charges come off my invoice?**

No, they stay. Fallback credit, in beta on Claude Platform under the header `fallback-credit-2026-07-01`, refunds neither the server tools that ran before the refusal nor the refusal itself. Its effect is limited to the retry: tokens that the refused request read from its cache are billed at the fallback model's cache read price instead of its write price. Whether a particular refusal is billed is a matter of refusals and fallback pricing, separate from the credit. You can avoid paying twice for the tools, though. If the retry continues from the partial response, finished server tools aren't billed again.